Literal mapping is charted in the memo, while other infringement theories are only flagged. Where the doctrine of equivalents looks plausible on an element, an attorney must do the construction; where a read rests on induced, contributory or divided infringement, an attorney must do the analysis. The literal pass quotes each independent claim exactly, rates each element yes, no or possibly with a basis, and ends in a stated literal read. It repeats for every independent claim of every selected patent in the memo of `fto-triage`, the freedom-to-operate skill in the ip-legal plugin of Anthropic's claude-for-legal repository.